# Checking Vendor AI Terms Against Company AI Policy

The `/vendor-ai-review` skill belongs to the ai-governance-legal plugin in the anthropics/claude-for-legal repository. It reviews a vendor's AI terms from the position of the deployer or buyer. One of its steps is the AI policy consistency check, which compares what the vendor's contract says with the commitments in the team's own AI policy. Those commitments are recorded in the plugin's configuration file:

```
~/.claude/plugins/config/claude-for-legal/ai-governance-legal/CLAUDE.md
```

The skill lists four common conflicts.

**Training on company data.** The policy forbids vendors to train on the company's data, while the vendor's terms allow training by default. The remedy belongs in the contract, which needs either an explicit prohibition or an opt-out confirmation.

**Human review.** The policy requires a person to review outputs for certain use cases, while the vendor's terms declare AI outputs final. Here the remedy lies in a different place. The company's workflow has to impose the human step, and the vendor terms are not the instrument for it.

**Vendor lists.** The vendor is absent from the company's approved vendor list, or it appears on the blocklist.

**Disclosure.** The policy requires telling affected parties, but the vendor imposes a confidentiality obligation covering AI system capabilities, and that obligation would prevent the disclosure.

The instruction that closes the check leaves no room for tolerated inconsistencies: "Flag every mismatch. One of them has to change." A mismatch means that the policy and the vendor terms cannot both stand as written, so Claude is told to report each one.